**Who is responsible for what in the Claude API memory tool**

A conversation with Claude ends, but some knowledge should outlast it, such as a project's naming conventions or the status of a long migration. The memory tool provides this through files in a `/memories` directory that persist between sessions. The work divides among three parties.

**Claude** issues the commands. There are six: `view`, `create`, `str_replace`, `insert`, `delete` and `rename`. Together they let Claude read, create, update and remove memory files.

**The SDK** supplies a starting point. The Python, TypeScript, Java and C# SDKs include helper classes or functions for implementing the memory backend.

**The developer** owns everything else. Memory is a client-side tool, which means the application's own implementation controls storage. Three duties follow.

1. *Storage.* The handlers decide where the contents of `/memories` are kept.
2. *Access.* The reference implementations have no built-in access control. When more than one person uses the system, the tool handlers must authenticate the user and give each user a separate memory directory.
3. *Content.* API keys, passwords, tokens and other secrets never belong in a memory file. Personally identifiable information (PII) calls for caution, and privacy regulations (GDPR, CCPA) should be checked before user data is persisted.

This plain Python sketch illustrates the second duty. It is application code and not an SDK API:

```python
from pathlib import Path

def memory_root(authenticated_user_id: str) -> Path:
    return Path("/srv/app/users") / authenticated_user_id / "memories"
```

Each of the six command handlers would resolve `/memories` paths under the directory that this function returns.